Payroll-prep, a skill in Anthropic's small-business plugin, has Claude deliver the validated run sheet in the format the owner has stored. Claude checks the `Output preference` value in the owner's `## Business context` block and never defaults to a markdown file. The default is a visual artifact, an HTML page in the house style. When the preference is "Best for skill", the visual artifact is used as well, because the run sheet is something the owner approves person by person.